# Pull request: add a review queue to the Python booking extractor

**Why.** The extractor asks Claude for a booking date through structured outputs on the Claude API. Models later than Claude 5.5 can stop with `schema_enforcement_failed` when a response doesn't match the schema, and until now such emails disappeared silently.

**Change.**

```python
import json
import anthropic

client = anthropic.Anthropic()
review_queue = []

SCHEMA = {
    "type": "object",
    "properties": {"date": {"type": "string"}},
    "required": ["date"],
    "additionalProperties": False,
}

def extract(email):
    for attempt in range(2):
        response = client.messages.create(
            model="claude-opus-5-6",
            max_tokens=1024,
            messages=[{"role": "user", "content": f"Extract the date: {email}"}],
            output_config={"format": {"type": "json_schema", "schema": SCHEMA}},
        )
        if response.stop_reason == "end_turn":
            texts = [b.text for b in response.content if b.type == "text"]
            return json.loads(texts[-1])
        print(f"No usable output: {response.stop_reason}")
        if response.stop_reason != "schema_enforcement_failed":
            break
    review_queue.append(email)
```

**How it maps to the four recovery steps.**

1. *Discard.* Only `end_turn` reaches `json.loads`, which receives the last `text` block. A failed response never enters the history, and no tool calls from it run.
2. *Resend.* The loop sends the request a second time. If server tools are added later, note that they might have run already and can run again.
3. *Compare.* After a second failure, the maintainer checks that the prompt and the schema ask for the same keys and values. Both ask for `date` here.
4. *Escalate.* When they match, the email goes to a person through `review_queue` instead of being dropped.

**Why not loop longer?** Resending might not help when the email lacks a value that the schema requires, or describes a case that the schema can't express.